**Q: Idle prewarmed processes are basically free, right? I was going to keep several around with the TypeScript Agent SDK.**

They have a real memory cost. A spare is a Claude Code process started by `prewarm()` before it has a session, and each one uses roughly 230 to 260 MB while it waits for you to call `claim()`. The figure is per spare, so four waiting spares come to about 920 to 1,040 MB. Include that in your sizing if you keep more than one, for example when sessions need different `mcpServers`, `hooks`, or `plugins` values and therefore a separate spare for each set. `prewarm()` is alpha and requires TypeScript Agent SDK v0.3.282 or later.